**Which thread runs a callback in the Anthropic Java SDK?**

`AnthropicClient`, the default client of the Anthropic Java SDK, is synchronous. Calling `async()` on it switches to asynchronous execution, where a call to the Claude API returns a future and you chain work onto it:

```java
AnthropicClient client = AnthropicOkHttpClient.fromEnv();

MessageCreateParams params = MessageCreateParams.builder()
    .maxTokens(1024L)
    .addUserMessage("Hello, Claude")
    .model(Model.CLAUDE_OPUS_5_6)
    .build();

CompletableFuture<Message> message = client.async().messages().create(params);
message.thenApply(result -> result.content());
```

The lambda has to run on some thread, and the usual answer is the *completion executor*. Every client has one, with three jobs: it starts async requests, it processes their responses, and once a call completes it runs the callbacks that were chained on with methods like `thenApply`.

Three kinds of callback run elsewhere.

| Callback | Where it runs |
| --- | --- |
| Attached after the future has already completed | The thread that attaches it |
| Attached with an `Async`-suffixed method such as `thenApplyAsync` | Not on the completion executor |
| Handler for an async stream | The `streamHandlerExecutor` |

In the example, then, timing decides the thread. If the call is still pending when `thenApply` is attached, the completion executor handles the lambda on completion. If the future has already finished, the attaching thread runs it.

Capacity matters because requests, responses and callbacks all draw on the same executor. The default one grows to at most 64 threads. Once all 64 are occupied, as can happen when callbacks block, further work is executed by whichever thread submits it. The result can be a blocked caller, even though the call was asynchronous, or a blocked thread belonging to the HTTP client.